**Retry now or gather input first? MCP client behavior after an incomplete response**

An MCP client that gets an incomplete response may resend its original request right away only if the server asked for no input, as happens when an overloaded server sheds load. If the server did ask for something, such as an elicitation answer from the user, building that input first is mandatory (MUST). The deciding signal in Model Context Protocol proposal SEP-2322 (Multi Round-Trip Requests, created 2026-02-03, status Final) is whether the `InputRequiredResult` message contains the `inputRequests` field.